**Q: Does Claude's bioRxiv connector only fetch papers, or can it show trends like how fast preprint submissions are growing?**

It also reports statistics. Two tools in the connector, `get_content_statistics` and `get_usage_statistics`, provide metrics over time on submission volumes, cumulative growth, abstract views, full-text views and PDF downloads. These figures are platform-wide, so they describe activity across the preprint platform as a whole. They suit meta-researchers and bibliometricians who track platform growth trends in open science. To use them, ask Claude something like "Analyze preprint submission trends and usage statistics for platform growth over time."